**Signing in to a managed MCP server when the identity provider has no discovery document**

Some identity providers publish no discovery document. Claude Desktop v1.24012.0 (2026-07-21) covered that case on third-party (3P) deployments by letting a managed MCP (Model Context Protocol) server state its authorization and token URLs in `oauth.authorizationUrl` and `oauth.tokenUrl`. A second situation was handled too: the sign-in callback may come from a host that differs from the one in the authorization URL. The field added to permit callbacks from such hosts was `oauth.additionalRedirectReferrerHosts`.